**One of my DeFi rows in the TRES-vs-DeBank report has two badges on it. Is that intended?**

Yes, that is by design. In the report produced by the tres-asset-balance-validation skill from the TRES Finance plugin for Claude Code, a DeFi position row that has a match in TRES Finance shows two badges. One is a purple `POSITION` badge, which identifies the row as a token underlying a DeFi position. The other is a match-status badge reading `MATCH`, `MINOR` or `MAJOR`, which grades how far the TRES amount differs from the DeBank amount. The pair appears when TRES has data for the position; a position token with no TRES data is given the purple position status.